**`claude-fable-5-2` and `claude-mythos-5-2` as executors**

`claude-fable-5-2` and `claude-mythos-5-2` have the shortest advisor list in the Claude API advisor tool (beta). When one of them is the executor, the request's top-level `model`, the advisor named in the tool definition has to be `claude-mythos-5-2` or `claude-fable-5-2`. Any other advisor returns a 400, and that includes `claude-fable-5-1` and `claude-mythos-5-1`. This definition works with both executors:

```json
{
  "type": "advisor_20260301",
  "name": "advisor",
  "model": "claude-mythos-5-2"
}
```